**Our JWKS endpoint was down for a while, and now the federation issuer shows a timestamp in `jwks_polling_disabled_at`. How do I get Anthropic fetching keys again?**

On a Claude API federation issuer, that timestamp means Anthropic's JWKS poller, which fetches the issuer's signing keys, has paused polling after repeated fetch failures. Fix the upstream JWKS endpoint first. Then re-enable polling by sending this body via the issuer update endpoint (POST):

```json
{ "jwks_polling_disabled": false }
```

The field that you send is `jwks_polling_disabled`, without the `_at` suffix. You may need a Console session for this step if the issuer backs a rule with any scope other than `workspace:developer` or `workspace:inference`.